`runner.generate_tool_call_response()` in the Claude API's Python SDK tool runner (beta) returns a turn's tool results as a dict shaped like `{"role": "user", "content": [...]}`. Call it while iterating over the runner, when `message.stop_reason == "tool_use"`. Edit the `tool_result` blocks, for instance by adding `cache_control` for prompt caching. Then pass the assistant message and the edited dict to `runner.append_messages()`, which keeps the runner from auto-appending the original result.

```python
for message in runner:
    tool_response = None
    if message.stop_reason == "tool_use":
        tool_response = runner.generate_tool_call_response()

    if tool_response is not None:
        for block in tool_response["content"]:
            if block["type"] == "tool_result":
                block["cache_control"] = {"type": "ephemeral"}

        runner.append_messages(message, tool_response)

    print(message.content)
```